# Checklist: before you lower effort to save time or tokens

Lowering `output_config.effort` in the Claude Messages API gives up some capability for faster, cheaper responses. How freely you can do so depends on the model.

**Claude Fable 5: step down for routine work.** Most tasks begin at `high`, the default, and `xhigh` is for the most capability-sensitive workloads; both call for a large `max_tokens`. `medium` and `low` fit routine jobs, and the lower settings often beat what prior models achieved at `xhigh`. Two signs suggest a reduction: a task finishes but takes longer than it needs to, or you want a quicker, more interactive working style.

**Claude Opus 4.8: measure first.** Go to `medium` or `low` only after evals confirm that the lower level holds quality. The API default is `high`, and coding or agentic use cases should start higher, at an explicitly set `xhigh`.

**Claude Opus 4.7: check what the workload is sensitive to.** It has the same `high` default and the same `xhigh` start for coding and agents. `medium` is the step down for cost-sensitive workloads, while `high` is the minimum for most intelligence-sensitive ones.

**Claude Haiku 5.5: look at the prompt.** `low` costs the least and responds the fastest, which suits chat, short tool tasks and simple high-volume requests. Long agent prompts are the weak spot: skipped searches, early stops and missed checks become more likely at that level.

**Claude Opus 5: confirm the goal.** If the complaint is long replies, effort is the wrong tool. On this model it changes how much thinking happens and does not reliably shorten what the user reads. State the length you want in the prompt.